**Q: Someone pasted three identifiers into our team chat. How can I tell which is the workspace ID for Claude Models on Google Cloud (Anthropic managed), and how would I confirm it?**

Look for the one that begins with `wrkspc_`, for example `wrkspc_01AbCdEf23GhIj`. That prefix marks a workspace ID. To confirm it, open the Claude Console and go to **Settings > Workspaces**, where the IDs are shown. For this offering, you reach the Claude Console by clicking **Open Claude Console** on the Claude page in the Google Cloud console, and of the three predefined IAM roles only `roles/claude.admin` on the project allows that. If you can't get in, ask a person who can open the Claude Console to send you the ID.